**Tool features that reached the Ruby SDK on 2026-09-22**

Inline tool definitions and pinning of the MCP (Model Context Protocol) tool list became available as beta features in Anthropic's Ruby SDK on 2026-09-22. The tool runner changed on that date as well, gaining a compaction method for use ahead of its next turn. That method is named `compact_before_next_turn()`, and anthropic-sdk-ruby 1.73.0 was the release that introduced all three.

```ruby
compact_before_next_turn()  # tool runner method, added in 1.73.0
```